**I'm new to all this and want my workshop agent to act like an executive assistant: check a calendar, find a time to meet, write up an email. Which pre-built pieces cover that?**

Enable the `schedule` tool category. In the Agent SDK workshop (anthropics/agent-sdk-workshop), a tool category is a group of pre-built tools that you turn on in your breakout's Python `config.py`:

```python
TOOL_CATEGORIES = ["schedule"]
```

That gives the agent three tools matching your list: `get_calendar`, `find_meeting_slot` and `draft_email`. The category reads its data from `calendar.json`. It's intended for chief-of-staff and executive-assistant agents. Full tool names follow `mcp__<category>__<tool>`, which makes the slot finder `mcp__schedule__find_meeting_slot`.